A loyalty program coordinator at a grocery chain regularly asks for new customer groupings and custom figures. He has heard that colleagues read Adobe data from Claude, and he wants to know whether he could also create and manage things there.

According to its Claude marketplace listing, the Adobe Customer Journey Analytics plugin lets users "create and manage segments and calculated metrics" as well as pull metric data. Among its 24 tools are four whose names begin with the prefix `upsert_`:

- `upsert_Segment`
- `upsert_CalculatedMetric`
- `upsert_Audience`
- `upsert_Project`

The first two names match the segments and calculated metrics he asks for. The other two refer to audiences and projects. No upsert tool is listed for dimensions, data views or date ranges. To get the plugin, he opens claude.com/marketplace/plugins/adobe-cja and selects "Add to Claude."